`model`, `workspace_id`, `api_key_id`, `service_tier`, `product` and `actor` are among the dimensions of Claude Platform's Usage and Cost Analytics API (beta). The `/v1/organizations/analytics/usage` endpoint reports token and request counts along them, and `/v1/organizations/analytics/cost` reports USD cost. A request chooses its dimensions with `group_by[]`, up to five of them. Any dimension left out of the grouping comes back as `null`, so grouping by `actor` alone leaves `model` as `null` in the rows.